**Decision guide: name what is missing, then pick the Claude Platform tool**

A request to the Claude API can fall short because Claude lacks information, lacks a place to run code, or lacks the right tool. Identifying the gap points to the feature that fills it.

| What is missing | Typical request | Tool |
|---|---|---|
| Web information, with no address known | "Which airports announced new routes this month?" | Web search tool |
| The content of a page whose address is known | "Summarize the announcement at this URL." | Web fetch tool |
| Computation or an output file | "Find the outliers in these delay figures and save a report." | Code execution tool |
| A tool that should be found and loaded when needed | An agent that picks up capabilities as a task unfolds | Tool search tool |

**Information gaps.** The first two rows both concern the web, and they split on how the work starts. Web search runs a search and attaches citations to the results it finds. Web fetch begins with particular URLs and reads what is there. Ask whether the user supplied a topic or an address.

**Computation gaps.** Choose code execution when the task is data analysis, file generation, or a solution that improves over repeated attempts. The code runs in a sandboxed container. A delay report that needs a first calculation, a correction and a rerun matches the iteration case.

**Tool gaps.** Choose tool search when tools should be discovered and loaded on demand. Although its name resembles web search, its subject is tools and not web content.

A single application can have more than one gap. An airline operations assistant might read a known schedule page with web fetch and then analyze the figures with code execution.